**Reading the context window in Claude Code**

Claude Code takes its instructions and extensions from files: `CLAUDE.md` memory files, rules, skills, subagent definitions and settings. When an instruction is ignored or a configured feature never appears, there are three usual explanations. The file didn't load, it loaded from a different location than expected, or another file overrode it. Telling these apart starts with seeing what the session actually contains.

The `/context` command provides that view. It reports everything occupying the context window of the current session, grouped into these categories:

- system prompt
- system tools
- MCP tools
- custom subagents, each with the source it loaded from
- memory files
- skills
- conversation messages

Because the output confirms whether `CLAUDE.md`, rules or skill descriptions are present at all, `/context` is the command to run before any other.

Three details affect how the output should be read. The first concerns display: in fullscreen mode, `/context` collapses the per-item breakdown, and `/context all` expands it.

The second concerns skills. The skills section of `/context` includes bundled skills. The separate `/skills` command lists what is available from project, user and plugin sources and leaves bundled skills out, so the two lists can differ without anything being wrong.

The third concerns memory files. A `CLAUDE.md` file in a subdirectory loads on demand, not at session start, and for that reason it doesn't appear in the `/context` breakdown. Its absence is expected. For any other memory file missing from the breakdown, the next step is to check its location against the rules for how `CLAUDE.md` files load.